**I'm writing the setup part of a README for a small Python script that calls Claude. I don't want contributors installing things into their system Python. Which commands go in?**

Give them three lines. The first creates a project folder and moves into it, the second builds and activates a virtual environment (a private package directory, here named `.venv`), and the third installs the Anthropic Python SDK, whose package name is `anthropic`:

```bash
mkdir claude-quickstart && cd claude-quickstart
python3 -m venv .venv && source .venv/bin/activate
pip install anthropic
```

Keep that order, so that `pip install anthropic` runs after the environment is active and the SDK lands inside the project. The folder name `claude-quickstart` is the one that the Claude Platform quickstart uses. In code, the SDK is then loaded with `import anthropic`.